A real-estate assistant is moving to Claude Fable 5.1, and its maintainer suspects that the history-trimming code will cause trouble. She is ready to rewrite it, but the app logs only final replies and has no record of what it sends to the Claude API.

The rewrite should wait. Claude Fable 5.1 has preserved thinking: when earlier turns, tools or the system prompt change between requests, later `thinking` blocks are dropped or the request fails. If an application cannot yet capture its request bodies, adding that capture is the first change of the migration, because it is the measurement channel for everything after it. Diffing consecutive requests and replaying them against the API both depend on those files.

She adds capture at the HTTP layer, saving bodies and the `anthropic-beta` header, one conversation per `.jsonl` file, and then examines the trimming code.